**Every time I step away, my computer dozes off and my local project thread pauses. Is there a setting for that?**

Yes, in the Claude desktop app. A Claude Code project thread (public beta) that runs on your computer through Remote Control works only while that computer is awake, so it pauses whenever the machine sleeps.

To stop the computer from going to sleep on its own, open **Settings > Code** or **Settings > Claude Code** in the desktop app. Find the **Keep computer awake for Claude Code** dropdown and choose **While Remote Control is on**. You still need to leave the connection running: the thread stops if the desktop app or `claude remote-control` quits.